A startup is ready to leave the Launch stage when it can show three things: growth that repeats and comes through specific channels, a product that holds up under production workloads, and operations that no longer bottleneck on the founder. These are the three exit criteria that Anthropic lists for that stage in its guide "The Founder's Playbook: Building an AI-Native Startup."